Two engineers at a wind-farm operator disagree about a number in a log. One thinks it is a code invented by the proxy, and the other thinks it came from their turbine-telemetry MCP server. They run a Claude Enterprise MCP tunnel with Docker Compose, and the second engineer is right: on a `request completed` line in the log of the stack's proxy, `mcp-proxy`, the `status` field holds the response of the organization's own MCP server.

To see it, have a member ask Claude to use one of the connector's tools, then run this within 2 minutes:

```bash
docker compose logs --since 2m mcp-proxy | grep "request completed"
```

Choose the line with the connector's hostname in `request_host`. A `200` or `202` at request time means the tunnel works, `401` before sign-in is normal, and any other status for the call needs tracing to where the request failed.